**Comparison: two ways a self-hosted worker proves who it is**

A worker for self-hosted Claude Managed Agents (beta) is the process that claims work for agent sessions. The credential it presents depends on how you access Managed Agents.

**With the environment service key**

`ANTHROPIC_ENVIRONMENT_KEY` lets the worker poll the work queue and submit results back to sessions.

- *Reach:* the key is scoped to one environment's work queue.
- *Separating untrusted code:* consider a separate workspace and environment for each trust boundary.
- *Detecting a leak:* this is your task. Unusual usage patterns may be visible to Anthropic, but the fact that a key was compromised is not something it can know.
- *Responding:* revoke the key and generate a new one as soon as you suspect exposure. Every request is checked for revocation, so the worker's next call with the old key no longer works.

**Through a cloud platform**

The worker uses that platform's credentials in place of the environment service key, and tool calls should run where those credentials are unreachable.

- *Reach on Claude Models on Google Cloud (Anthropic managed):* the worker's IAM role covers all workspaces in the Google Cloud project.
- *Separating untrusted code there:* give each untrusted workload a project of its own, since workspaces within one project don't narrow the worker's access.

**The difference that matters most**

A team that learned isolation with the service key may assume that a new workspace also creates a boundary on Google Cloud. On Claude Models on Google Cloud (Anthropic managed) it doesn't, because the IAM role spans the project. Two untrusted workloads there call for two projects.